**From a report in `$OUTPUT_DIR` to a `file_id`**

Getting a generated report out of Claude's sandbox depends on where the command leaves it. Files at the top level of `$OUTPUT_DIR` are captured, and files written elsewhere are not returned:

```bash
python /tmp/make_report.py && cp /tmp/report.pdf "$OUTPUT_DIR/" && ls "$OUTPUT_DIR"
```

If this succeeds, the `ls` text appears in `stdout`, `return_code` equals 0, and the PDF gets an entry with a `file_id` in `content`, which the Files API uses for retrieval. The object holding these fields is the Claude API code execution tool's `bash_code_execution_result`.